# How to highlight cited passages from a Claude response

A reader interface can mark which paragraphs of a document supported an answer. The steps below use `search_result` blocks in the Claude Messages API with `claude-opus-5-6`, and plain Python on the JSON form of the messages.

**1. Send the document as separate text blocks.** One search result can carry several passages under a single `source` and `title`:

```python
guide = {
    "type": "search_result",
    "source": "https://docs.company.com/api-guide",
    "title": "API Documentation",
    "content": [
        {"type": "text", "text": "Authentication: All API requests require an API key."},
        {"type": "text", "text": "Rate Limits: The API allows 1000 requests per hour per key."},
        {"type": "text", "text": "Error Handling: The API returns standard HTTP status codes."},
    ],
    "citations": {"enabled": True},
}
```

**2. Walk the assistant's text blocks.** Blocks that use a search result carry a `citations` array of `search_result_location` objects. Connecting text has no `citations` field at all, so the loop needs a default for it.

**3. Slice the original content.** `start_block_index` is 0-based and `end_block_index` is exclusive, which matches Python slice notation:

```python
def passages_to_highlight(assistant_message, search_results):
    for block in assistant_message["content"]:
        for c in block.get("citations") or []:
            cited = search_results[c["search_result_index"]]
            yield cited["content"][c["start_block_index"]:c["end_block_index"]]
```

Here `search_results` lists every `search_result` block in the order it appears in the request.

**4. Check the outcome.** A citation of the rate limits passage has a start of 1 and an end of 2, so the slice contains one block. Its text is what `cited_text` holds, because that field contains exactly the text of the cited blocks. Highlighting works at block level only, since Claude cites whole blocks and never a substring within one.